Out of habit, Dmitri started his new C# server with the host setup he uses in other .NET projects, `CreateDefaultBuilder`. The server is meant for Claude for Desktop and talks over standard input and output. He never prints anything himself, so he assumes the console will stay quiet.

A C# Model Context Protocol (MCP) server that uses the STDIO transport should create its host builder with `CreateEmptyApplicationBuilder` instead of `CreateDefaultBuilder`. This ensures that the server does not write any additional messages to the console, which matters because writing to standard output corrupts the JSON-RPC messages and breaks a STDIO server. Dmitri changes the start of `Program.cs`:

```csharp
var builder = Host.CreateEmptyApplicationBuilder(settings: null);

builder.Services.AddMcpServer()
    .WithStdioServerTransport()
    .WithToolsFromAssembly();
```

This choice is only necessary for servers using the STDIO transport.